# Workspace Rate Limits in the Claude API: Endpoints and Types

The Claude API reference covers workspace rate limits with two endpoints. Both paths begin with `/v1/organizations/workspaces/` and identify the workspace by its `workspace_id`.

## Reading limits

List Workspace Rate Limits is a GET request that lists the rate limits of a workspace:

```
GET /v1/organizations/workspaces/{workspace_id}/rate_limits
```

## Changing limits

Set Workspace Rate Limits is a POST request. Its path adds a second parameter, `rate_limit_id`, after `rate_limits`:

```
POST /v1/organizations/workspaces/{workspace_id}/rate_limits/{rate_limit_id}
```

This endpoint works on rate-limit overrides, and it does two jobs: it can set them and it can clear them. Its scope is a single rate-limit group within the workspace.

## Named types

Three definitions accompany these endpoints in the reference.

- `WorkspaceRateLimitType` is the rate limiter type. It has nine possible values, among them `fast_itpmca`, `fast_otpm`, `input_tokens_per_minute` and `input_tokens_per_minute_cache_aware`.
- `WorkspaceRateLimitValue` is defined as an object.
- `WorkspaceRateLimitUpdateValue` is also defined as an object.

The two object names are easy to confuse, since they differ only by the word `Update`. `WorkspaceRateLimitType` is a different kind of definition from either of them: it is a set of string values, each naming a type of rate limiter, such as `"fast_otpm"` or `"input_tokens_per_minute"`.